During a redeploy, the MCP server behind a music-mastering service stops answering for a while. An album's mastering job, started by an agent, is reported as failed, yet the finished tracks later appear in storage.

The job ran as an MCP Task, a long-running MCP call in a Claude Managed Agents session with async tools (beta, header `managed-agents-2026-04-01`). Anthropic's server checks a task's status until the task ends. If the MCP server rejects a status check, or the checks keep failing, Anthropic's server closes the call with an error result. It sends no cancel request in either case, so the work might still finish on the MCP server.

Two steps follow for the developer: keep the MCP server answering status checks while tasks are open, and look at the job's state on that server before mastering the album again.